**I'm fairly new to this. My request uses thinking and strict tools, and the thinking I got back looks too short to explain the output tokens used. Could a bad tool call be involved?**

It could. With strict tool use in the Claude API (`strict: true` on a tool, which holds inputs to your JSON Schema), a call sometimes doesn't match its schema or names a client tool that isn't in the request. Such a call can affect thinking for the remainder of that request in two ways. First, thinking that never appears in the response can still count toward your output token limit. Second, the response might contain no further thinking blocks. After a mismatch, don't estimate output usage from visible thinking alone, and don't write code that depends on more thinking blocks arriving.